**`next_page` and `page` in the Claude Tag API**

`next_page` is the response field that drives pagination in Claude Tag API lists, which return 20 items by default. Send its value back as the `page` parameter to get the following page, and keep going until `next_page` is `null`. The API is in beta for Claude Enterprise organizations. Here `NEXT_PAGE` holds the `next_page` value from the previous response:

```bash
curl \
  "https://api.anthropic.com/v1/organizations/claude_tag/slack_channels?slack_workspace_id=T01ABCD2EFG&page=$NEXT_PAGE" \
  -H "x-api-key: $ANTHROPIC_API_KEY" \
  -H "anthropic-version: 2026-10-21" \
  -H "anthropic-beta: experimental-claude-tag-2026-10-21"
```